**When watching the bucket is the wrong test**

A property-management software company has a go-live checklist with one line for storage: "confirm fresh files arrive." It is about to apply that line twice. One case is a new workspace whose bucket already receives data from another workspace. The other is a landlord client that keeps its own bucket.

The checklist line reflects the usual verification for Enterprise Frontier Safeguards (EFS) on Claude Platform, which looks for new objects under `slab/` or `safeguards-data/slab/` in a bucket the platform holds. Both upcoming launches are exceptions to it:

- **Another workspace already sends data to the platform's bucket:** follow the "Check your setup" procedure in the EFS setup guide.
- **The customer holds their own bucket:** use the check for a linked workspace, since that customer's requests travel through their linked workspace.

The checklist needs three variants, chosen by who holds the bucket and whether it already receives data.